`platform_telemetry_destination_workspace_removed` appears in the Compliance API feed (`GET /v1/compliance/activities`) when a workspace leaves a telemetry destination's workspace list. There are two causes: a change to the list, or deletion of the destination. For a list of type "include", the removal ends delivery of that workspace's spans to the destination. For a list of type "exclude", the destination receives the spans again, except when the destination was deleted.